**Programmatic tool calling on the Claude API: the idea**

In traditional tool use, every tool call is a round trip through the model. Claude requests a tool, your application returns the result, and Claude is sampled again with that result in its context window. Programmatic tool calling replaces this pattern. Claude writes code that invokes your tools from inside a code execution container, so a series of calls no longer needs a pass through the model for each one.

Two benefits follow. Workflows that involve several tools finish with lower latency. Token consumption also drops, because Claude's code can filter or process what the tools return before any of it enters the context window.

An expense audit shows the scale of the difference. Suppose the job is to check budget compliance for 20 employees. Handled the traditional way, the job needs 20 separate model round trips, and thousands of expense line items pile up in context as it goes. With programmatic tool calling, one script performs all 20 lookups, filters the results, and hands back only the people who went over their limits. The material that Claude has to reason over falls from hundreds of kilobytes to a few lines.

The effect has been measured on agentic search benchmarks such as BrowseComp and DeepSearchQA, which test multistep web research and complex information retrieval. Adding programmatic tool calling on top of basic search tools raised performance by 11 percent on average and used 24 percent fewer input tokens.